To let Claude interact with the 10x Genomics Cloud platform, the Claude plugin marketplace lists an extension made for that purpose. It is named after the platform, 10x Genomics Cloud, and can be found at claude.com/marketplace/plugins/10x-genomics-cloud. According to its listing, the extension is what enables Claude to work with the platform, where users handle single-cell analysis pipelines by conversing with Claude.